**Before adopting async tools, do I need to strip server tools and the MCP connector out of my requests?**

We also use programmatic tool calling, extended conversations with thinking blocks, and `thread`.

**Answer:** They can all stay in the Claude Messages API request. The limit is on which calls can be async, meaning answered first with `status: "running"` and completed later. Server tool calls, MCP connector calls and calls made by Claude's code through programmatic tool calling can't be. A direct call to a custom tool can. To keep a slow tool out of Claude's code, set `allowed_callers` to `["direct"]` or omit the field.

Thinking blocks in earlier responses are supported. The `thread` field is supported with limits, so check its rules for async tools before sending it.